Tool calls, not a clock, prompt the memory sync check on a self-hosted Claude Managed Agents (beta) SDK worker. After each call to a tool running in your sandbox, `EnvironmentWorker` compares the time since the last sync with a minimum spacing, 15 seconds by default. That spacing is `memory_sync_interval` (TypeScript: `memorySyncIntervalMs`; Go: `MemorySyncInterval`). A separate choice, whether the agent's local file deletions carry through to the memory store, is controlled by `memory_sync_deletions` (TypeScript: `memorySyncDeletions`; Go: `MemorySyncDeletions`).